# Questions and answers: which listed files can be downloaded on Google Cloud?

These answers concern List Files (`GET /v1/files`) in the beta Files API, called on Google Cloud (Anthropic managed).

**How is the list requested?**

The URL is on `claude.googleapis.com` and contains the project, the `global` location and the workspace ID. An access token printed by `gcloud` goes in the `Authorization` header. This command also trims each entry to the fields discussed below:

```bash
curl https://claude.googleapis.com/v1/projects/$ANTHROPIC_GOOGLE_CLOUD_PROJECT/locations/global/workspaces/$ANTHROPIC_GOOGLE_CLOUD_WORKSPACE_ID/invoke/v1/files \
    -H 'anthropic-version: 2026-10-21' \
    -H "Authorization: Bearer $(gcloud auth application-default print-access-token)" \
  | jq '.data[] | {id, filename, downloadable, expires_at}'
```

**Is every file in the list downloadable?**

No. Each metadata object may include `downloadable`, a boolean that states whether the file can be downloaded. The field is optional and defaults to `false`, so an application should offer a download only when the value is `true`.

**What does `expires_at` mean?**

It is an RFC 3339 datetime that marks when the file will expire and become unavailable for download. A value of `2025-05-15T18:37:24.100435Z` gives that moment as May 15, 2025, at about 18:37 UTC.

**What if `expires_at` is null?**

A null value belongs to a file that does not expire.

**How is the time set for uploads that specify a lifetime?**

For a file uploaded with `expires_in_seconds`, the expiry equals the upload time plus that many seconds.